A deputy general counsel at an insurer is setting up his second legal plugin and is puzzled that it skips some questions he answered before but still asks others. The `cold-start-interview` skill of the `employment-legal` plugin draws the line between shared and per-plugin answers. The company profile that the claude-for-legal plugins share, stored at `~/.claude/plugins/config/claude-for-legal/company-profile.md`, holds practice setting, company name, industry, what the company sells, size, jurisdictions, regulators, risk appetite and escalation names. The skill says these should not be re-asked if the profile exists. Plugin-specific questions stay with each plugin; the skill's examples are playbook positions, review framework, house style and supervision model. He can expect to confirm the company facts in one line and then answer the plugin-specific questions for `employment-legal`.